**Sending a user's words together with background output**

A user types a question just as a slow job finishes, and both go to Claude in one message. The question is placed at the end, after the job's output. Sorting the outputs is unnecessary: the answer to a `wait` call may precede or follow the outcome of an earlier call. Async tools on the Claude Messages API, which deliver slow results late, keep the general `user` message rule that `tool_result` blocks lead and text follows.